Is the model doing the work required to be cheap or non-Claude? Is that model genuinely weak? Does the task produce an artifact that can be seen and checked? A developer cutting the cost of a Claude-powered app with an eval can ask these three questions before considering a team of models. If every answer is no, one strong model at a suitable effort level is normally the better choice. A yes marks one of the documented exceptions that warrant a task-shape preflight for a multi-model topology.